An "unresolved" pair, in the alts-brief skill of Anthropic's Claude for Financial Advisors plugin, is two positions whose names would match but for fund number (Fund V beside Fund VI), share class (Class A beside Class I or no class) or a legal suffix only one carries, or a position given only as an identifier that no source ties to a name. Both rows stay and count, and "For the advisor" asks whether they are one fund. Each affected total and flag names the pair and states its one-fund value; if their figures differ at one as-of date, it notes a conflict and the advisor is also asked which is right.